**Worked example: one ticket through Claude's Customer Support plugin**

This example follows an imagined ticket through four commands of Customer Support, a plugin in the Claude marketplace. Suppose a customer writes in to report that a feature has stopped working.

1. **Sort the ticket.** The support agent runs `/triage`, the command for categorizing and routing tickets. The plugin applies structured categorization to the incoming ticket and assesses its priority.

2. **Look for an answer.** Next the agent runs `/research`. The plugin researches customer questions across multiple sources, and this command looks up answers in the tools that the user has connected.

3. **Write to the customer.** The agent uses `/draft-response` to produce a customer-facing reply. The plugin drafts professional responses and tailors them to two things: the situation, and the channel.

4. **Hand the problem on.** Suppose the issue turns out to need engineering attention. The agent runs `/escalate`, which builds an escalation brief, a package of information for the team that takes up the issue. The plugin puts full context, reproduction steps and business impact into that package. Escalation applies in the same way when an issue needs product attention.

The order shown here is one possible path. A ticket that needs no engineering or product attention would not call for the fourth step.